A run could pick up a credential for the wrong Claude API workspace and place Managed Agents resources there. Where Terraform created the intended workspace in an earlier configuration, have the later configuration name it, and Anthropic's Terraform provider will halt on a mismatch. One case behaves differently: for a personal or service account key scoped to the organization, the named workspace is the one used, rather than the credential deciding. The argument for both is `workspace_id` in the provider block.

```hcl
provider "anthropic" {
  organization_id = var.organization_id
  workspace_id    = "wrkspc_01AbCdEf23GhIj"
}
```